Which file holds a round's pass rate? A developer tuning a hiking trail recommender on Claude assumes it is the one named like a summary, and starts filling it with averages and totals.

That effort is unnecessary in Claude Platform's hill-climbing workflow (`/claude-api hillclimb`), where each round's change to the app is a variant such as `v1/`. The report recomputes aggregate statistics from the variant's `results.jsonl`. `summary.json` is only a header for the variant in the report, and all its fields are optional:

```json
{ "description": "Enable web_search tool",
  "target": "system_prompt",
  "suspicious": "val lift not replicated on a second seed" }
```

The `target` value must be `system_prompt`, `skill`, `tools` or `code`. For the trail app, the developer removes the averages, describes the round's change, and notes any doubt about the result in `suspicious`.